`verifyWebhookSignature` is the function in the Zoom plugin's webhook example (Anthropic's knowledge-work-plugins repository) that checks a Zoom webhook's signature. It builds a message from `v0`, the `x-zm-request-timestamp` header and the stringified request body, joined by colons. That message is hashed with HMAC-SHA256 keyed by the webhook secret and output as hex, then prefixed with `v0=` and compared to the `x-zm-signature` header.

```javascript
function verifyWebhookSignature(req, secret) {
  const message = `v0:${req.headers['x-zm-request-timestamp']}:${JSON.stringify(req.body)}`;
  const hashForVerify = crypto
    .createHmac('sha256', secret)
    .update(message)
    .digest('hex');
  
  const signature = `v0=${hashForVerify}`;
  return signature === req.headers['x-zm-signature'];
}
```